**I'm fairly new to multiagent sessions. What are the thread webhooks, and what sets each one off?**

A Claude Managed Agents session can open extra threads for multiagent work, and three webhook events (beta) report on them:

- `session.thread_created` fires when a new thread opens, either because an additional agent called by the session's agent is starting work or because the session's advisor is being consulted.
- `session.thread_idled` fires when an agent in a multiagent interaction is waiting for input.
- `session.thread_terminated` fires when a child thread was archived or exhausted its retries. It never covers the primary thread.

Workflow runs are included as well: all three events fire for each thread of a workflow run, so an endpoint subscribed to them hears about those threads too.